**Lab exercise: build a federated Claude client in Python, one hop at a time**

*Setting:* a pod on Azure Kubernetes Service (AKS) configured for Entra Workload Identity, with a federation rule already created at Anthropic. Authentication takes two hops at runtime, and you write only the first.

**Part 1: the Entra hop.** Write a function that sends the Kubernetes-projected token, stored in the file at `AZURE_FEDERATED_TOKEN_FILE`, to Microsoft Entra's token endpoint as a federated `client_credentials` assertion. Replace `<APP_ID>` with the client ID of the app registration that represents the Claude API audience.

```python
import os
from pathlib import Path

import anthropic
import requests
from anthropic import WorkloadIdentityCredentials


def get_entra_token() -> str:
    federated_token = Path(os.environ["AZURE_FEDERATED_TOKEN_FILE"]).read_text()
    response = requests.post(
        f"https://login.microsoftonline.com/{os.environ['AZURE_TENANT_ID']}/oauth2/v2.0/token",
        data={
            "client_id": os.environ["AZURE_CLIENT_ID"],
            "grant_type": "client_credentials",
            "scope": "api://<APP_ID>/.default",
            "client_assertion_type": "urn:ietf:params:oauth:client-assertion-type:jwt-bearer",
            "client_assertion": federated_token,
        },
        timeout=5,
    )
    response.raise_for_status()
    return response.json()["access_token"]
```

**Part 2: the Anthropic hop.** The Entra access token, not the projected file, is what gets traded at Anthropic's `POST /v1/oauth/token`. Hand your function to `WorkloadIdentityCredentials`, and the Anthropic Python SDK performs that exchange and runs the refresh loop.

```python
client = anthropic.Anthropic(
    credentials=WorkloadIdentityCredentials(
        identity_token_provider=get_entra_token,
        federation_rule_id=os.environ["ANTHROPIC_FEDERATION_RULE_ID"],
        organization_id=os.environ["ANTHROPIC_ORGANIZATION_ID"],
        service_account_id=os.environ["ANTHROPIC_SERVICE_ACCOUNT_ID"],
        workspace_id=os.environ.get("ANTHROPIC_WORKSPACE_ID"),
    ),
)
```

**Check your work.**

1. Is `get_entra_token` passed without parentheses? The option receives the function itself, and the SDK calls it again for each refresh.
2. Is the file read inside the function? Placed there, the read happens on every call.
3. Did you add your own request to `/v1/oauth/token`? Remove it, because the SDK already makes that exchange.
4. Is `ANTHROPIC_WORKSPACE_ID` read with `os.environ.get`, while the three other `ANTHROPIC_` variables use square brackets?